**`docker logs "$NEW"` and `docker rm -f "$NEW"` in MCP tunnel recovery**

These two commands begin the recovery when the second tunnel client fails during a connect token switch for a Claude Enterprise MCP tunnel on Docker Compose. `NEW` is the shell variable holding the second client's container ID. The first command shows the cause of the failure, and the second removes the container. Run them in that order, in the same shell that ran the switch and set `NEW`.

```bash
docker logs "$NEW"
docker rm -f "$NEW"
```